**A turn reports 733 output tokens and 148 thinking tokens. Did the model generate 733 or 881?**

733. In Claude API usage, thinking tokens are a portion of `output_tokens`, not a separate amount added on top. Those numbers match one run of Anthropic's inventory agent example on Claude Opus 5.5: the second turn produced 733 output tokens, 148 of them thinking, and the first turn produced 595, 99 of them thinking. They come from a single run, so treat them as a sample.

There is a second place thinking shows up. An agent sends each response back whole in `messages`, so the thinking returns as input on the later requests of the conversation. Account for that when you look at what a multi-turn agent uses overall.